**Design note: Claude tooling for an engineering department**

*Context.* The department has three groups: mobile developers who work in Xcode, backend engineers who want Claude Code, and a platform group that works with Microsoft Foundry. The company is on a Claude Enterprise plan.

*Decision 1: mobile developers get Claude in Xcode.* Xcode is Apple's IDE (integrated development environment). Claude in Xcode offers code completion, debugging and refactoring inside it, so this group can stay in its existing editor.

*Decision 2: backend engineers get Claude Code under the company plan.* Claude Code works with a Team plan or an Enterprise plan, so the company's Enterprise plan qualifies. A sister company on a Team plan could make the same choice.

*Decision 3: the platform group uses Claude in Microsoft Foundry.* This group needs Claude models through Microsoft Foundry, and Claude in Microsoft Foundry is the way to access them there.

*Decision 4: repository questions go through the GitHub connector.* This pre-built, ready-to-use integration lets engineers browse repos, review PRs, search code and manage issues with Claude.

*Measurement.* Engineering leadership asked how it will know whether the Claude Code rollout took hold. Administrators will report from Claude Code Usage Analytics, which tracks Claude Code adoption and usage across the organization.

*Summary.* Xcode work maps to Claude in Xcode, model access through Foundry maps to Claude in Microsoft Foundry, and Claude Code comes with the organizational plan and its own analytics.